The product launch is over, and Hana, who manages tooling for a marketing agency, wants the launch configuration for Claude removed from the campaign's Slack channel. Her cleanup job ran twice by accident, and the second run logged an error.

The job uses Detach Bundle from Anthropic's beta Claude Tag API, which detaches a Bundle from a Slack channel or a Slack workspace. The request names the Bundle and the Bundle Target, which is the attachment between the Bundle and that channel or workspace:

```http
DELETE /v1/organizations/claude_tag/bundles/{bundle_id}/targets/{target_id}
```

A repeated detach returns 404. The first run detached the Bundle, and the second run repeated the same request, which explains the entry in Hana's log. A cleanup job that may run more than once should expect that status on the repeat.